UTC is the time zone of the clock that a dynamic workflow in Claude Managed Agents (beta) can read today, although the API doesn't promise this behavior. The clock matters because a run's agents don't know the date or the time. A system prompt line has the workflow read it and pass it along:

```text
Take the current time inside the workflow and give the date and time to every agent.
```

Since the workflow does the reading, the approach also works for an agent that has no `bash` tool.